Working CRUD endpoints, input validation in place, passing tests with coverage above 80% and a README with API docs are conditions that can be checked, unlike the request to "make it good." A todo API prompt that lists them and ends with `Output: <promise>COMPLETE</promise>`, the phrase signaling completion, illustrates clear completion criteria. That practice is the first of four, followed by incremental goals, self-correction and escape hatches, in the prompt-writing advice of Anthropic's Ralph Loop plugin README for Claude Code.